**Q: Since bad lab values can lead to lowering a dose or pulling someone from the trial, I assume I should list the withdrawal reasons again in the dosing part of the FDA Clinical Protocol Template from anthropics/healthcare?**

No. Section 6.1.2, Dosing and Administration, of the template in Anthropic's clinical-trial-protocol skill says, "Do not restate reasons for withdrawal of participants," and tells writers to cross-reference relevant sections as appropriate. What does belong in 6.1.2 is dose modification: address changes for specific abnormal laboratory values of concern or for other adverse events (AEs) known to be associated with the planned study intervention. If appropriate, also provide a dose de-escalation schema with intervention modifications.